Two sets of terms cover resuming a turn on Claude while that capability remains in beta. One is the agreement that the customer holds with Anthropic, such as the Commercial Terms of Service. The other is the Beta Services section within the Service Specific Terms. The capability in question is named Resumable Messages, and the beta header that identifies it has the exact value `resumption-2026-10-08`.